**Q: Our team lead asked me to "define the agent" for our Claude Managed Agents project. I pictured a long-running process, but I'm not sure that's right. What am I defining?**

You are defining a configuration. In Claude Managed Agents, which is in beta, an agent is a reusable, versioned configuration that sets Claude's persona and capabilities. Five kinds of things go into the bundle: the model, the system prompt, the tools, the MCP servers, and the skills. Together they shape how Claude behaves during a session. So the task from your lead comes down to choosing which Claude model powers the agent, writing its system prompt, and deciding which tools, MCP servers, and skills it gets.